**Archiving versus permanent removal in HubSpot**

About 90 days is how long an archived HubSpot CRM record remains in the recycle bin, and archiving (a soft delete) is all that `DELETE /crm/v3/objects/{type}/{id}` does. Removing a record permanently, with no way to reverse the action, takes a separate request whose body is `{idProperty, objectId}` or just `{objectId}`. In the hubspot-api skill of Anthropic's claude-tag-plugins repository, that permanent GDPR delete is the endpoint below.

```
POST /crm/v3/objects/{type}/gdpr-delete
```